A wedding-seating planner runs as a Ruby service whose launcher script hands it one particular secret key at startup. The developer has been copying that value into an environment variable just before building the client, and would like a more direct way to supply it.

For Claude Managed Agents in Ruby, the `anthropic` gem's constructor accepts a key through the `api_key:` argument. Here the placeholder string stands for the value that the launcher supplies:

```ruby
client = Anthropic::Client.new(api_key: "your-api-key")
```

This form is meant only for cases like this one, where a specific key must be injected. Otherwise the default is `Anthropic::Client.new` with no arguments, which resolves credentials from `ANTHROPIC_API_KEY`, `ANTHROPIC_AUTH_TOKEN` or an `ant auth login` profile and is preferred for local development. The real key should reach `api_key:` at runtime instead of being hardcoded in the file.